A regulatory writer at a small drug company is drafting a protocol meant to show that a new tablet is not worse than the standard treatment. She wonders why no power calculation was run when the draft reached its statistics stage.

She is using the clinical-trial-protocol skill from Anthropic's life-sciences GitHub repository. Its Step 4, Clinical Protocol Operations and Statistics, tells Claude not to run `scripts/sample_size_calculator.py` for non-inferiority designs, meaning trials that aim to show an intervention is not worse than control. The reason is that the calculator has no option for a non-inferiority margin, so it cannot size these trials.

The rule applies regardless of where the design was stated. It holds if Section 4 (Study Design) of the protocol describes a non-inferiority trial, and it holds if she chooses non-inferiority when asked for statistical parameters.